A vendor of a document drafting assistant deploys through whichever cloud each customer already uses. The developer wonders whether handling for replies cut off by safety checks is needed everywhere, and whether a planned agent feature is covered as well.

Streaming refusals, where a safety classifier stops a response midway, are available through the Messages API for all models on Amazon Bedrock, Amazon Bedrock (bedrock-runtime), Claude Models on Google Cloud (Anthropic managed), Claude Models on Google Cloud (Google managed) and Microsoft Foundry. Each of those deployments should check for `stop_reason` `"refusal"` when the stream ends and replace the partial text with a message. The agent feature is different: Managed Agents support for streaming refusals is listed only for the Claude API and Claude Platform on AWS, where it is in beta. For the five cloud platforms above, the Messages API is the only listed API.